While preparing a workshop on building with Claude, an instructor named Joy gets a question from a student: Claude can already call functions, so is the protocol everyone mentions just a new name for that? She needs a precise answer for her slides.

The student has voiced a common misconception. The Model Context Protocol (MCP) and tool use are complementary but different concepts. Tool use is about Claude calling functions to accomplish tasks. MCP is about who provides those functions: someone else has already implemented them in an MCP Server, a dedicated server that wraps an outside service, so the developer does not write them.

Joy can illustrate this with a GitHub tool such as `get_repos`. Claude calling it is tool use. Getting that tool from a GitHub MCP Server, already written, is what MCP adds.